**Q: Disk is getting tight on our Docker Compose install of self-hosted Claude Managed Agents. I normally just prune volumes. Fine here?**

Don't prune, because that can delete the files of live sessions. As long as the disk isn't full yet, do this:

1. Copy the files you need from sessions that you've finished with or that have passed the idle limit.
2. Archive the finished sessions from your API client.
3. Export your project name as `COMPOSE_PROJECT_NAME` if the stack uses a custom one.
4. Run the cleanup from the directory containing `docker-compose.yml`:

```bash
docker compose exec sandbox cma-clean-workspaces now
```

The command removes the volumes of sessions that are archived or past the idle limit, and their files are deleted permanently. A disk that is already full needs the separate full-disk recovery procedure.